Carlos plans corporate events. He'd like Claude to show venue maps in a conversation and to carry figures from his budget workbook over to his pitch deck without retyping them. His administrator can see whether the organization allows either by querying the Claude Compliance API.

The response of `GET /v1/compliance/organizations/{organization_id}/settings` holds two relevant booleans. `third_party_interactive_content_enabled`, the admin setting "Interactive content", reports whether Claude can show maps, images and other visual content from third-party services. `work_across_apps_enabled`, the admin setting "Let Claude work across apps", reports whether Claude can share context between apps such as Excel and PowerPoint.

If one of these names is missing, the administrator should remember that the endpoint omits settings the organization's administrators cannot change, for example ones not available to the organization.